**Q: In a Claude Code plugin, an agent is just a slash command under another name, right?**

No, the two have different jobs. The agent-development skill in Anthropic's plugin-dev toolkit (GitHub repository anthropics/claude-plugins-official) describes agents as autonomous subprocesses that handle complex, multi-step tasks independently. It draws the line in one sentence: "Agents are FOR autonomous work, commands are FOR user-initiated actions".

By that distinction, an action that a user starts belongs in a command, while multi-step work carried out independently belongs in an agent. The toolkit also covers them separately: the command-development skill is about creating slash commands, and agent-development is about creating autonomous agents.